**Running a custom deep-research benchmark on the agentic search harness**

A team with its own deep-research questions can evaluate Claude without rewriting the agent. In the Claude Cookbook agentic search harness, built in Python on the Messages API, the loop stays fixed from one benchmark to the next. Three things are supplied for a new benchmark: a grader function, a few lines of configuration, and the dataset. That dataset is a list of rows in the shape `[{problem, answer, answer_type}]`.